Claude in Chrome, the browser extension that lets Claude read, click, and navigate websites, has its own permission in an organization's role-based permissions. That permission is separate from the one for Claude Cowork. The extension doesn't inherit a user's Cowork access, so on Team and Enterprise plans an admin manages the two products separately, and access to Cowork says nothing about whether a person can use the extension.